**Briefing: automatic deletion of idle sessions in Claude Desktop on third-party (3P)**

Anthropic's changelog entry of Sep 10, 2026, titled "Auto-delete idle sessions in Claude Desktop on third-party (3P)", introduced a control for IT teams and admins. With it, an admin decides how many days an idle session remains on a person's device before it is deleted. Anthropic calls the feature session retention.

**Which deployment it applies to.** Claude Desktop on third-party, abbreviated 3P, is the form of Claude Desktop in which model inference is sent through a provider that the organization configures. When the entry appeared on Sep 10, 2026, Anthropic described session retention as "available now" for organizations that run Claude Desktop in this way.

**What it removes.** Three kinds of session fall within the feature: chat sessions, Cowork sessions and Code sessions. Once the number of days chosen by the admin has passed, an idle session is deleted from the person's device automatically. The files that the app stored for that session are removed together with it.

**What admins should note.** The deletion is permanent, and it covers both the session and its stored files. It concerns sessions that are idle, and the length of the period is the admin's choice, expressed in days.